# Choosing Plugins and Connectors for a Competitor Audit in Claude Cowork

Before scoring competitor screens against usability heuristics in Claude Cowork, a designer can add the Design plugin and connectors to outside tools. This guide matches each one to a need.

## The Design plugin

The Design plugin speeds up design work across critique, design system management, UX writing, accessibility audits, research synthesis and dev handoff. Two of its commands serve different purposes:

| Need | Command |
|---|---|
| Structured feedback on a screen's usability, hierarchy and consistency | `/design-critique` |
| Auditing, documenting or extending a design system | `/design-system` |

Where an admin manages plugins and Design isn't available yet, the designer skips this step. The heuristic audit prompt runs without the plugin.

## Connectors

A connector links Claude to a tool, and Claude is more powerful when it works directly with a team's systems. The user adds one connector per tool that Claude should use, and permissions and access remain under the user's control.

| Situation | Connector | What Claude can do with it |
|---|---|---|
| The team's current frames are in Figma | Figma | Set competitor screens beside those frames for comparison |
| A competitive workshop is coming up | Miro | Place the scored teardown on a board |
| Competitor docs sit in a Drive folder, or a shareable Doc is wanted | Google Drive (optional) | Read that folder and write the teardown back as a Doc |

A team that keeps its designs in Figma and runs workshops in Miro would connect both. It can leave out Google Drive, which is the optional connector for this task.